"Paste a link or a doc, or give me the short version" is the standard request for any setup answer that runs past a sentence in Anthropic's `regulatory-legal` plugin. It spares users from retyping material they have likely written down, such as an escalation matrix, handbook, playbook, style guide, company description, jurisdiction list or matter portfolio. An interviewer who makes people re-type what they have already written "has failed the first job of an interviewer," in the words of the plugin's cold-start-interview skill in the `claude-for-legal` repository.